A nightly transcript sync at an engineering firm keeps retrying a request for one desktop conversation. The answer is always 404, and that conversation never appears in any listing either. Zero data retention (ZDR) is in effect for the session in question.

This is how the Compliance API behaves for such sessions in Claude Enterprise organizations. Local sessions are those that run on users' machines, served under `/v1/compliance/apps/sessions/local`. When ZDR is in effect for a local session, it is excluded from list results. The retrieve endpoint and the messages endpoint both return 404 for it.

Retrying therefore doesn't help while ZDR applies. The developer can have the sync skip a session known to be under ZDR and note in the report that list results omit those sessions, so the totals are read correctly.